Overnight, a greeting-card company generates next season's verses through the Message Batches API, using style guides uploaded with the Files API. By day, a live preview calls the Claude Messages API. The developer expects one audit trail of Anthropic staff views to span all three.

Access Transparency on Claude Platform, available to eligible customers, follows the boundary of zero data retention (ZDR): it covers the same APIs and features that ZDR covers. The Message Batches API, the Files API and Anthropic-hosted stateful applications are outside ZDR, so data they handle gets no Access Transparency record.

The overnight verses and the uploaded style guides will never produce `anthropic_access` activities in the Compliance API Activity Feed. The live preview's prompts and responses can, provided that the features it uses are ZDR eligible, its platform is listed as covered, and no other exclusion applies.